The Claude apps gateway carries no separate license and no per-seat fee. It ships as part of the `claude` binary, the same binary that Claude Code uses. An organization running the gateway has two costs to account for: model inference, which it pays for through its existing commitment, and the compute that hosts the gateway.